**Routing the Compliance API to a reviewer**

The Compliance API records Claude conversation content and audit log events, but a record that no one reviews is not actually a control. Once it is enabled, the decision that matters is who reads it. Many companies already have a place where security logs go, such as a SIEM (security information and event management system) or the central collection point of their security tooling, with an owner who reviews them. Routing the Compliance API there makes Claude one more source in an existing review process.